**Single sign-on after a Claude Enterprise domain claim**

Single sign-on (SSO) through the organization's provider is how users reach Claude after migrating under an Enterprise domain claim, the process that closes personal accounts on a company's email domain. Go to claude.ai and sign in with the work email, and you are redirected to the company's login page. A new sign-in is required because finishing a move, or the closing of the personal account, signs the user out on all devices. If sign-in fails, the user may not be set up in the company's identity provider yet and should contact the IT admin.